Nadia is the brand manager for a coffee subscription company. More of her friends now ask chat assistants for recommendations, and she wants to know whether her company shows up in those replies and for which questions. The Ubersuggest plugin for Claude has a feature named AI Search Visibility for this purpose. Its marketplace listing says the feature lets users see how their brand appears in AI assistant answers, with per-prompt visibility reports, meaning that visibility is reported for each prompt. The plugin's tools include `brand_config`, `brand_prompts` and `brand_visibility_overview`. To use it, Nadia connects her Ubersuggest account and asks Claude in plain language how her brand appears in assistant answers, overall or prompt by prompt. The data available to her follows her Ubersuggest plan limits.